**Four size-related changes in Claude Code 2.1.280, compared**

Claude Code 2.1.280 touched four places where the size of some text matters. They differ in what is measured, whether a number is given, and what the release did about it.

| Where | What is measured | Threshold | Change in 2.1.280 |
|---|---|---|---|
| MCP servers | Tool descriptions and server instructions | 2,048 characters | Cap made adjustable |
| VS Code chat box | Pasted text | Over 800 characters or over 2 line breaks | Paste is marked |
| Code Review | REVIEW.md instructions | Named in the check run | Cuts and omissions reported |
| Hooks | Hook output | Not given in the changelog | Sizes and counts added to telemetry |

The MCP change is a control. Setting `CLAUDE_CODE_MAX_MCP_DESCRIPTION_LENGTH` changes the 2,048-character cap for every MCP server in the session.

The VS Code threshold triggers a label: a paste past either figure is marked so that Claude can distinguish it from typed text. The same chat box also began removing invisible Unicode formatting and tag characters, with a notice when they come from pasted text, and before sending for anything else.

Code Review and hooks gained reporting. When REVIEW.md instructions are cut or left out of a review for exceeding a size limit, the Code Review check run says so and names the file and the limit. For hooks, the `hook_execution_complete` OpenTelemetry event carries output sizes and the number of oversized outputs saved to a file. A related hook improvement concerns time: the UserPromptSubmit timeout notice and the debug log identify which hook command timed out.